**Design note: where an MCP client gets its header names**

Under Model Context Protocol SEP-2243 (created 2026-02-04, Final), the names of `Mcp-Param-*` headers on the Streamable HTTP transport come from `x-mcp-header` annotations in a tool's `inputSchema`. The SEP preserves the design as accepted, and the current specification is authoritative.

Consider a `generate_report` tool whose server exposes a priority so that infrastructure can favor certain requests. Its schema contains this property:

```json
"priority": {
  "type": "string",
  "description": "Request priority: low, normal, or high",
  "x-mcp-header": "Priority"
}
```

A call with `"priority": "high"` carries these headers:

```http
Mcp-Method: tools/call
Mcp-Name: generate_report
Mcp-Param-Priority: high
```

The first two lines derive from the request body, while the name in the third depends on the schema. Client behavior therefore varies with what the client knows about the tool.

- **A schema is in hand.** The client MUST use the most recently obtained `inputSchema` when constructing `Mcp-Param-*` headers.
- **No schema was ever obtained.** The client SHOULD send the request and omit `Mcp-Param-*` headers.
- **The server rejects the call** because required `Mcp-Param-*` headers are absent or disagree with the body. The client SHOULD fetch the current `inputSchema` through `tools/list`, then resend the original request with the right headers.

A call to `tools/list` is not the only way to learn a definition. Clients MAY pre-load tool definitions from elsewhere, such as configuration or an earlier session. A client that pre-loaded `generate_report` can emit `Mcp-Param-Priority: high` with no preceding `tools/list` call.